Every fall, a sixth-grade earth science teacher meets students who believe summer happens because Earth is closer to the sun. Repeating the right answer has never dislodged the idea. She wonders whether Claude could help, or whether it would only recite the textbook line again.

The reasoning test in "Testing the edges," an exercise in Claude Academy's AI Fluency for K-12 Educators course, lets her find out. On a topic she knows cold, she asks Claude to clear up a common misconception, in this case the one about the seasons. She then checks whether the reply tackles the real confusion, the thinking that makes the wrong idea feel right to students, or just restates the fact. The check matters because the course names challenges with complex reasoning as a current limitation of generative AI. In the exercise, this step follows a question that tests the knowledge cutoff.